**A query mixing meeting embed, REST and webhooks**

A developer query that touches embedding a meeting, calling the REST API and receiving webhooks serves as the worked illustration in the Zoom plugin's `zoom-general` routing reference, found in anthropics/knowledge-work-plugins. In that sample, which is illustrative, the confidence is 0.9 and the `needsClarification` list is empty. The supporting skills chained to the decision are `zoom-oauth`, `zoom-rest-api` and `zoom-webhooks`, and the skill placed in the lead is `zoom-meeting-sdk`. The reference titles this sample "Handoff Contract (Example Output)".

```json
"primarySkill": "zoom-meeting-sdk",
"chainedSkills": ["zoom-oauth", "zoom-rest-api", "zoom-webhooks"]
```